Everything in Anthropic's example prompts for curbing Claude's hallucinations fits in the user message. The document is inserted through a variable wrapped in tags, for instance:

```text
<documents>
{{DOCUMENTS}}
</documents>
```

A privacy policy example uses `<policy>` tags around `{{POLICY}}` the same way. Below the tagged block come the instructions for grounding or verification, such as extracting quotes or checking each claim. Above it, the prompt can begin by telling Claude what position it holds, as in "As our Data Protection Officer" or "As our M&A advisor." That opening move is role assignment.